**Code review: a bug-report triage request on the Claude API**

The pull request switches a triage service to a Claude 4.6 model and leaves the conversation layout unchanged:

```text
user:      Read this crash report, summarize it, and rate its severity.
assistant: Sure, I can help. Here is the requested summary:\n
```

**Blocking: the request will fail.** The closing assistant line is a prefill, a partial reply supplied for Claude to continue. Beginning with Claude 4.6 models and Claude Mythos Preview, a prefill on the last assistant turn returns a 400 error. Delete the line, then cover each of its jobs separately.

**Introductory text.** `Here is the requested summary:\n` existed to get past the lead-in. A system prompt instruction does this now: "Respond directly without preamble. Do not start with phrases like 'Here is...', 'Based on...', etc." You could also have Claude write inside XML tags, use structured outputs (responses that follow a schema you give), or use tool calling. Keep a small post-processing step if a stray preamble would break the parser.

**The agreeable opener.** "Sure, I can help" was added to steer around unnecessary refusals. Claude on these newer models is much better at refusing appropriately, so a clearly written `user` message should be enough without prefill. State there what the report is and what you want done with it.

**Severity rating.** Rating severity is a classification task. Either give Claude a tool with an enum field containing the valid labels, such as `low`, `medium` and `high`, or use structured outputs.